**Two processes, one named pipe**

On Windows, browser automation from Claude Code can run into trouble when a different process already holds the named pipe that Claude Code needs. Other open Claude Code sessions that might be using Chrome should be closed, and Claude Code itself should be restarted. This Windows-specific named pipe conflict in the Chrome integration shows up under the error code EADDRINUSE.